Knowledge that an agent gathers on Monday can still be available in Friday's session when it is kept in persistent storage that outlasts any single session. Claude Managed Agents (beta) offers this as memory stores, attached to a session as a `memory_store` resource. Versions, redaction and preconditions are all supported, and on self-hosted sandboxes a local copy is synced by the SDK worker. Memory store endpoints use the `agent-memory-2026-07-22` beta header; adding `managed-agents-2026-04-01` to the same request returns a 400.